**Q: Where does ai-governance-legal keep my contract positions on AI vendors, and where's the format for assessments set?**

They sit in two separate sections of the practice profile, the saved configuration for the AI Governance plugin in Anthropic's claude-for-legal repository. The vendor AI governance section holds the positions in your vendor AI playbook, including training-on-data, liability and model-change notice, among others. The impact assessment house style section controls how an AI impact assessment (AIA) is shaped: its section order, its risk scoring format and its stakeholder framing. Both are listed in the map that `/ai-governance-legal:customize` displays, so either can be changed there without repeating the cold-start interview.